**Why an author cannot approve their own MCP extension change**

A maintainer who writes a pull request against a Model Context Protocol (MCP) extension cannot supply the sign-off for it. The approval has to come from one or more other Extension Maintainers, meaning people listed in the repository's `MAINTAINERS.md`. Beyond that review, the maintainers SHOULD work changes out in the extension's Working Group or Interest Group, using the group's process for making decisions. SEP-3392 (created 2026-09-25) names the non-author sign-off on a pull request "Extension Maintainer approval".